**Per-row cost from four token counts**

Per-row cost in an eval comes from four numbers in the `usage` block of the Claude API response: input, output, cache-read and cache-write tokens. Each count is priced at the rates of the model that the row actually ran on, cache rates included. A flat assumed rate is never acceptable. Neither is estimating tokens from string length, because the error in such estimates is large enough to reverse which variant appears cheaper.